**Five mistaken beliefs about Security posture and the Compliance API**

Security posture is the claude.ai Organization settings page that rates Claude settings against Anthropic's recommended controls. An attestation is a person's recorded statement about one control. The Compliance API reads changes from the Activity Feed and current ratings from the results endpoint.

**"An attestation saved without an end date is permanent."** It has no `review_date` to reach, but the other endings remain. Someone can clear or change it. On an automatic control (rated by a check) or an information-only control (reported, unrated), a change in the current value ends it. An accepted risk on some automatic controls also ends once the check passes.

**"Our Claude Console organization will show up too."** It will not. For Console organizations, and for any plan other than Claude Enterprise, no Security posture activities are recorded and the endpoint responds with 404.

**"A parent key can read results when the page is turned off."** The parent organization's key receives the same 404 as any other key, until the page is turned on for that organization.

**"Deleting the organization wipes its attestation activities."** They stay in the Activity Feed, which has a 6-year retention period. What stops at deletion is the organization's own keys.

**"Our data arrangement means attestations are not stored."** Anthropic keeps each control's latest attestation and any comment saved with it. Attestations are stored even for organizations that use customer-managed encryption keys, zero data retention for Claude Code, or a HIPAA-ready Enterprise plan.